Who may reach a Claude Code Discord bot, and how it answers, is set by eight top-level settings. Direct-message access comes from `dmPolicy` and `allowFrom`, the enabled guild channels from `groups`, and the extra mention triggers from `mentionPatterns`. Outbound behavior uses the other four: `ackReaction` for the reaction on receipt, then `replyToMode`, `textChunkLimit` and `chunkMode` for splitting long replies. All eight are keys of `access.json`, the config file of the Discord plugin in anthropics/claude-plugins-official.